The zoom-cobrowse-sdk skill in the partner-built Zoom plugin warns about what happens when its PIN rules for Zoom Cobrowse SDK customer/agent demos are ignored. Those rules say to show only the PIN from the customer SDK event `pincode_updated`, to use it for agent join, and to keep provisional or debug PINs from backend pre-start records away from users. Breaking them often makes the agent desk fail with `Pincode is not found`, code `30308`.